Halfway through checking that Amazon Bedrock reviews Claude's actions, a desktop support technician gets stuck twice. One instruction tells her to deal with a setting for server-side checks, and the results table tells her to inspect a gateway that her company doesn't run.

She is following "Test Auto mode checks on one device" for Claude Desktop on third-party inference (3P), the test that confirms the provider reviews actions in Auto mode, where a safety check blocks risky ones. With Amazon Bedrock as the provider, the **Server-side Auto mode checks** setting has no effect, so she skips any instruction that mentions it. Where the results table points to a gateway, the thing to examine in a Bedrock deployment is the proxy set with a base URL key. That step applies only if her company uses such a proxy.